**What triggers `tool_set_changed`**

`tool_set_changed` is a pattern in Claude's preserved thinking that points to a change in which tools a conversation lists. It appears when a plain tool is added to the list or removed from it after the conversation began. On a model that runs the prefix check, such as Claude Fable 5.1 on the Claude API, the consequence matches that of editing a tool's definition: `thinking` blocks minted before the change are no longer valid.